**Offering classification under Enterprise Frontier Safeguards (EFS)**

Offering classification labels each offering as promptable (open-ended instructions and open-ended output) or non-promptable (either or both reliably limited). Each class has its own EFS requirements. The class sets which of your own customers, called end customers, you can serve and how many user profiles you need. With EFS on Claude Platform, every end customer of a promptable offering has to be eligible when you first serve them with EFS. A non-promptable offering can serve all of its end customers, and only those who store their own safety data and review their own Safety Cases have to be eligible.